An engineer building a finance assistant depends on a vendor's expense API that he can't modify. Every lookup returns hundreds of line items stuffed with receipt URLs and merchant details, and the model's context window fills with noise. Programmatic Tool Calling (PTC) on the Claude API fits this problem: Claude writes code that calls the tools in the code execution environment and removes irrelevant data before it reaches the context window.

In the Claude Cookbook's expense example (November 24, 2025; Python 3.11 or higher, Anthropic Python SDK >= 0.72), `claude-sonnet-4-6` wrote code that fetched Q3 expenses for 8 engineering team members. The raw records were processed in code and did not reach the model's context. What returned was a short printed summary of the 3 employees whose travel totals exceeded the $5,000 standard budget: Alice Chen ($9177.88), Carol White ($6483.49) and Grace Taylor ($5289.35).